**Q: Which kinds of workloads is message threads really meant for? I'm trying to work out whether it's worth adopting.**

Anthropic says message threads, the Messages API feature in which an agent sends only what is new each turn, is best for active sessions where latency matters. It names three examples:

- **Long-running coding agents**, where each tool result or file edit adds to the conversation.
- **Computer use agents**, where screenshots stay with the thread instead of being re-uploaded on every turn.
- **Document- and image-heavy workflows**, where requests are made smaller.

Keep in mind that a thread, the conversation Anthropic holds in memory between turns, expires 5 minutes after its last request.